**How does the triple-click action in Claude's computer toolset decide where to click?**

In the Claude API's beta Messages reference, the computer toolset has a member tool named `triple_click`, whose input type is `BetaComputerTripleClickInput`. It presses the left mouse button three times in a row. The position depends on the `coordinate` field. When `coordinate` is supplied, the triple-click lands on that (x, y) pixel coordinate. When `coordinate` is left out, the click happens wherever the cursor currently sits. So a `triple_click` call with no coordinate is valid, and it acts at the cursor's present position.